**Storing turns unmarked and adding the cache marker at send time**

For multi-turn prompt caching on the Claude API, the saved chat log can stay free of `cache_control`, the field that marks a block for caching, while each outgoing request marks the newest user message. The Claude Cookbook tutorial of August 14, 2024 did this in Python. Turns are saved in plain form:

```python
def add_turn_user(self, content):
    self.turns.append({"role": "user", "content": [{"type": "text", "text": content}]})
```

When messages are needed, a reverse walk finds the final user turn, substitutes a copy carrying `"cache_control": {"type": "ephemeral"}`, and restores the original order. That logic is the `get_turns()` method of the tutorial's `ConversationHistory` class.